Tomás leads a team of five mobile developers. They have written down their conventions for naming and structuring code, and he worries that an automated reviewer will ignore those rules or need them pasted in before every review.

With the CodeRabbit plugin for Claude Code, that pasting is unnecessary. The plugin, an AI-powered code review tool listed in the Claude marketplace, automatically incorporates a project's CLAUDE.md file and its coding guidelines into reviews. The word "automatically" answers Tomás's worry: conventions recorded in CLAUDE.md or in the project's coding guidelines are taken into the review by the plugin itself. A developer on his team installs and authenticates the required CodeRabbit CLI, then runs `/coderabbit:review` or simply asks "Review my code" in Claude Code.